Regular expressions hold together the intake form of an animal shelter's PHP site: they fish the pet's name and species out of Claude's prose, and they break whenever the phrasing shifts.

Structured outputs make Claude's response follow a schema, and in the Claude PHP SDK the schema can come from a class. The class implements `StructuredOutputModel`, uses `StructuredOutputModelTrait`, and declares typed properties. Its name goes to `$client->messages->create()` as `outputConfig: ['format' => MyClass::class]`. The SDK derives the JSON schema from the PHP 8 property types and transforms it.

```php
use Anthropic\Lib\Concerns\StructuredOutputModelTrait;
use Anthropic\Lib\Contracts\StructuredOutputModel;

$client = new Client();

class PetIntake implements StructuredOutputModel
{
    use StructuredOutputModelTrait;

    public string $name;
    public string $species;
    public bool $microchipped;
}

$message = $client->messages->create(
    maxTokens: 1024,
    messages: [['role' => 'user', 'content' => 'Found a chipped tabby cat called Biscuit.']],
    model: 'claude-opus-5-6',
    outputConfig: ['format' => PetIntake::class],
);
```

On success, `$message->parsedOutput()` returns a `PetIntake`; check it with `instanceof` first, since a failed parse gives `null` or an error array.